**Everything looks stopped, yet the upgrade says otherwise**

The developer of a wedding-venue inquiry agent stops the old servers, one of which doesn't exit cleanly, and launches the new version seconds later. The log answers with `servers of another release are still running`. Did the attempt damage any data?

It didn't. In self-hosted Claude Managed Agents, this message means that the migration, the database schema change that runs before servers start, was refused. A refused migration leaves the database unchanged.

To continue, repeat the upgrade from its "Stop running work" step and make sure that every server stops. Timing explains this developer's case: a server that didn't shut down cleanly still counts as running for 20 seconds. Waiting those 20 seconds before starting the new release lets that server stop counting as running.